**The `if` condition on the `claude-security` job**

The `claude-security` job, in the sample pull request workflow of the Claude Security plugin for Claude Code, has an `if` condition that should be kept. It skips merge queue (`merge_group`) runs and Dependabot's runs on branches of the repository. Skipped runs pass. A repository with a merge queue uncomments the `merge_group:` trigger, and the job is then skipped there.

```yaml
if: >-
  github.event_name != 'merge_group'
  && (github.actor != 'dependabot[bot]'
  || github.event.pull_request.head.repo.full_name != github.repository)
```